**Q: Does model-driven vulnerability scanning have to be kicked off by hand, or have teams wired it into other things that happen in their security program?**

Some teams have wired it in. Anthropic's guide "Using LLMs to secure source code" (May 27, 2026) reports that some teams had gone as far as connecting their harnesses, the tooling that runs the models, to events. It gives three examples. A bug bounty report triggers an automated variant analysis, which searches for related instances of the reported bug. A security review triggers scanning and has candidate findings attached. A verified vulnerability updates the static analysis tooling so that the vulnerability is prevented in the future.